The metric for `/claude-api hillclimb` should be the outcome that the developer wants to improve in a Claude-powered app. A behavior that is merely assumed to correlate with that outcome does not qualify. One exception exists: when the real outcome is too expensive to measure every round, a behavioral proxy may stand in, provided that its use is stated up front and the winning version is run once on the real eval at the end.